**Our Claude traffic runs through Google Cloud, the Google-managed flavor, and we're still on Claude Opus 4.6. Do we have to upgrade before Claude can decide for itself how much to reason?**

No upgrade is needed. That behavior is adaptive thinking, in which Claude determines for each request whether to think and for how long. On Claude Models on Google Cloud (Google managed), the Messages API offers it for Claude Opus 4.6 and 16 other models:

- Fable: Claude Fable 5.2, 5.1 and 5
- Mythos: Claude Mythos 5.2, 5.1 and 5
- Opus: Claude Opus 5.6, 5.5, 5, 4.8 and 4.7
- Sonnet: Claude Sonnet 5.6, 5.5, 5 and 4.6
- Haiku: Claude Haiku 5.5

For a model where it is off by default, set the `thinking` field:

```json
{"thinking": {"type": "adaptive"}}
```